**Q: Which file do I download to upload my sales for the Small Business plugin's content-strategy skill? I don't know the report names.**

Anthropic's content-strategy skill names one export per app, each set to the last 90 days:

- **QuickBooks:** go to Reports, open the "Sales by Product/Service Detail" report, and export it to Excel or CSV.
- **PayPal:** go to Activity, then Download, and get "Completed transactions" as CSV.
- **Square:** go to Reports, then Item Sales, and export as CSV.

You only need one of them. Any of the three carries product name, date, revenue and usually quantity, which is everything the skill's sales analysis needs. This route is for owners who have no connector linked.